# Field reference: the four keys of a Google Cloud `provider_config`

Customer-owned storage, part of Enterprise Frontier Safeguards (beta), keeps a workspace's Sealed Safety Data in a bucket in your own cloud account. To register a Google Cloud Storage bucket through the Admin API with the Python SDK, pass `client.beta.organization.external_storage.create()` a `display_name` and a `provider_config` dict:

```python
import anthropic

client = anthropic.Anthropic()

storage = client.beta.organization.external_storage.create(
    display_name="Claude retention",
    provider_config={
        "type": "gcp",
        "project_number": "123456789012",
        "bucket_name": "acme-claude-retention",
        "region": "us-east5",
    },
)

print(f"id: {storage.id}")
```

| Key | Accepted value | Not accepted |
| --- | --- | --- |
| `type` | `gcp` for Google Cloud | — |
| `project_number` | The project's number, written as a string | A project ID such as `acme-claude-storage` |
| `bucket_name` | A new name of 3 to 63 lowercase letters, digits and hyphens, with a letter or digit at each end | A name that begins with `goog` or has `google` anywhere in it |
| `region` | One supported single region | A dual-region or multi-region |

The name has to be new because a Terraform file, applied later, is what creates the bucket. The project ID is needed at that later stage: you type it in when you download the file, and `terraform apply` receives the ID and the number as separate variables, `project_id` and `project_number`.

Two failures reported in `error.details.error_code` trace back to these values. After `unsupported_region`, pick `us-east5` or another region that **Connect storage** in the Claude Console lists. After `storage_already_registered`, your organization has registered this bucket before, so call `GET /v1/organizations/external_storage`, find its External Storage (Anthropic's record of the bucket) and take that record's `id`.

On success, store the returned `id`, which looks like `estrg_01SDCCSbTxrXDpWc1phhtcfK`. Subsequent setup steps refer to the bucket by it.